**Briefing: what Descript reported about Underlord usage**

*Subject.* Underlord is the Claude-powered AI agent inside Descript's video editor. The figures below are Descript's own, as published in Anthropic's customer case study.

*Model choice.* Underlord's model picker offers three Claude tiers. Sonnet models are the default for most users, Opus serves enterprise customers who prioritize quality, and Haiku suits fast, iterative sessions. Two-thirds of the models that users picked manually were Claude models, and more than two thirds of Underlord users either default to or select a Claude model.

*Adoption.* Over 30% of all Descript projects involved Underlord at some point in the project lifecycle.

*Output.* Agent users exported at a rate 8.6% higher than non-agent users, a figure also given in rounded form as 9%. They made nearly 50% more edits per export as well. The case study takes this as a sign that Underlord deepens the creative process and does not replace it.

*Conversion.* Free-to-paid conversion was 46% higher among users who engaged with Underlord than among otherwise active free users who did not.

*The team's view of impact.* For Descript's team, the most meaningful effect is widening who can make videos at all, more than efficiency for power users. Rachel Bloch Mellon, Head of AI Engineering, said Underlord might make a pro user who produces five videos a week much more efficient. She called it "an even bigger unlock" for a teacher who wants engaging content for students but lacks time to learn complex NLE (non-linear editing) software, and for a time-constrained small business owner who wants to elevate their brand messaging.